**Claude Code**

Claude Code is Anthropic's product for working on software with Claude from the terminal. The Claude Help Center sums it up in one line: "Use Claude in your terminal to write, review, and ship code." That description covers three stages of a developer's work, namely producing new code, checking code that has been written, and getting it shipped. The terminal, the text-based window where a developer types commands, is where this work with Claude takes place.